**The `attachments` item in Zoom's unsplash-chatbot**

`"type": "attachments"` is the body item that Zoom's unsplash-chatbot sample uses to display an image in a Team Chat chatbot message. It sits in `content.body`, below a `content.head.text` of "Image Results". The item carries `img_url`, `resource_url` and an `information` object with a title (the image description) and a description (a photographer credit). The Zoom plugin's Team Chat samples reference gives this pattern:

```javascript
{
  "content": {
    "head": { "text": "Image Results" },
    "body": [
      {
        "type": "attachments",
        "img_url": imageData.urls.regular,
        "resource_url": imageData.links.html,
        "information": {
          "title": { "text": imageData.description },
          "description": { "text": `Photo by ${imageData.user.name}` }
        }
      }
    ]
  }
}
```